Kenji keeps a few skills and plugins on his own laptop. They work when he runs Claude Code in the terminal, yet Claude Cowork on the same machine ignores them. His employer, a lab services firm on a HIPAA-ready Claude Enterprise plan, has applied the HIPAA configuration to Claude Code (local mode) and Cowork (local mode).

The difference is expected. Under that configuration, skills and plugins stored on a member's computer are available in the terminal and in the Code tab of Claude Desktop, unless managed settings turn them off. Cowork keeps them off until an Owner turns on the Skills setting in Organization settings > Plugins & skills, in the "Policy" tab. Kenji needs an Owner to make that change. In every one of these places, locally stored skills and plugins are not covered under Anthropic's Business Associate Agreement (BAA).